Debugging a retried refusal often begins with the question of which models actually ran. With Claude Platform's client-side fallback middleware, a beta SDK feature that sends refused requests on to the developer's listed models, the response itself holds the answer. Two places carry the information and are worth reading together: the `fallback` blocks and the `model` field.